**Q: My Claude Code skill is full of `$0` and `$1`, and my teammates can't tell which is which. Can I give the parameters real names?**

Yes. Declare them in the `arguments` list in the frontmatter of `SKILL.md`, then refer to each as `$name` in the body. Names bind to positions in the order you list them, so the first name receives the first argument, the second name the second.

```yaml
---
name: fix-issue
description: Fix an issue on a given branch
arguments: [issue, branch]
---

Fix issue $issue on the $branch branch.
```

Invoking `/fix-issue 42 main` expands `$issue` to `42` and `$branch` to `main`. Callers still pass values by position. If a declared name gets no matching argument, its placeholder expands to an empty string.